Working from the inside out makes a Claude batch easy to assemble in Go. First write the body of one request, then pair it with an identifying string, then collect the pairs. In the Anthropic Go SDK's Message Batches API, the body is an `anthropic.MessageBatchNewParamsRequestParams`, the pair is an `anthropic.MessageBatchNewParamsRequest` with `CustomID` and `Params`, and the collection is the `Requests` field of `anthropic.MessageBatchNewParams`.

```go
body := anthropic.MessageBatchNewParamsRequestParams{
    Model:     "claude-opus-5-6",
    MaxTokens: 16000,
    Messages: []anthropic.MessageParam{
        anthropic.NewUserMessage(anthropic.NewTextBlock("Explain tides briefly")),
    },
}
req := anthropic.MessageBatchNewParamsRequest{CustomID: "tides", Params: body}
params := anthropic.MessageBatchNewParams{
    Requests: []anthropic.MessageBatchNewParamsRequest{req},
}
```